`user.interrupt` has no effect on a Claude Managed Agents (beta) session that is paused at its session budget. The event is accepted and then ignored, and the current outcome (the rubric-graded goal the agent is working on) stays active. This is an exception to its usual behavior, which is to mark the outcome `interrupted` and leave the session `idle` for a new outcome or a conversational turn.